The `input` and `output` objects in the Zoom plugin's Scribe batch submit example say where a Zoom Scribe job reads audio and where it writes transcripts. Both use S3, with a placeholder bucket called `example-bucket`. The `input` object sets `mode` to `PREFIX` and gives a `uri` for a prefix of audio. The `output` object gives a `uri` for a transcripts prefix and sets `layout` to `PREFIX`. Their `auth` blocks are left out below.

```json
"input": {
  "mode": "PREFIX",
  "source": "S3",
  "uri": "s3://example-bucket/audio/"
},
"output": {
  "destination": "S3",
  "uri": "s3://example-bucket/transcripts/",
  "layout": "PREFIX"
}
```